Cross-session messaging in Claude Code is available on every provider. With the Anthropic Console, Amazon Bedrock, Claude Platform on AWS, either Google Cloud offering, or Microsoft Foundry, it is limited to the same machine. A Claude subscription does not carry that limit. On macOS and Linux, including Linux inside WSL 2, cross-session messaging requires Claude Code v2.1.224 or later.